One way to get a request to the right specialist agent is to treat every specialist, or subagent, as a tool. A coordinating agent then relies on a tool-calling model to choose which of these agent tools to invoke. It examines each incoming request, sends work to the role-specific agents that fit, and merges what they return. Anthropic's guide "Building Effective AI Agents" calls the coordinator a supervisor agent and the whole design a hierarchical or supervisory system.